**Resumable Messages refusal handoff: model IDs by family**

Resumable Messages refusal handoff (beta, header `resumption-2026-10-08`) lets another model take over a refused turn. It supports these 14 Claude models:

| Family | Model IDs |
| --- | --- |
| Fable | `claude-fable-5-2`, `claude-fable-5-1`, `claude-fable-5` |
| Mythos | `claude-mythos-5-2`, `claude-mythos-5-1`, `claude-mythos-5` |
| Opus | `claude-opus-5-6`, `claude-opus-5-5`, `claude-opus-5`, `claude-opus-4-8` |
| Sonnet | `claude-sonnet-5-6`, `claude-sonnet-5-5`, `claude-sonnet-5` |
| Haiku | `claude-haiku-5-5` |